**Q: Our lot records have gaps, so we can't trace every affected part. What does the claude-for-manufacturing NCR do with the suspect count then?**

It widens the scope and says why. The plugin's contract for the nonconformance report (NCR) applies this rule wherever traceability is incomplete, and it names the failure mode being prevented: narrowing scope to make the number look better. Sometimes the widened number is still only what can be counted, and the honest scope has no known upper bound. Then `qty_suspect_is_minimum` is true, marking `qty_suspect` as a floor, and every place the number is printed says "at least". The contract's example is "at least 660 (3 work orders x 220 ordered); other work orders on heat H-4140-2291 not yet ruled out".